A board game publisher shelved a prototype, and its developer removed the matching claude.ai project. A week later, a published rules summary still existed, and card layout files still sat on a designer's laptop and on the studio's self-hosted runner.

Both outcomes are expected. The removal went through Delete project in the Compliance API, used by Claude Enterprise organizations with the `delete:compliance_user_data` scope. For a project in the new projects experience, the call deletes the project with its remote sessions (some can remain), its attachments and the memory Claude keeps for it. Two forms of session output are outside its reach:

- Artifacts that the sessions published.
- Files that the sessions left on users' computers or on self-hosted runners.

These remain after the delete. The publisher's retirement checklist needs a separate line for each, handled apart from the API call.